A nonprofit's volunteer developer is drafting the configuration for a grant-research helper and wants to know what she must fill in and what she can leave for later.

An agent in Claude Managed Agents, Anthropic's hosted agent harness, has nine configuration fields, and only two of them are required: `name` and `model`. The other seven are optional: `system` for the system prompt, `tools`, `mcp_servers`, `skills`, `multiagent`, `description` and `metadata`. A first draft can therefore be very small:

```json
{"name": "grant-research-helper", "model": "claude-opus-5-5"}
```

She can add a `system` prompt and `tools` once she knows what the helper should do. Because the agent is a versioned configuration, an update that changes its settings later produces a new version, while the agent keeps the same ID.